**What `CLAUDE_CODE_SUBAGENT_MODEL_FORCE` disables**

`CLAUDE_CODE_SUBAGENT_MODEL_FORCE`, available in Claude Code v2.1.257 or later, switches off two ordinary ways of choosing a subagent's model. While it is on, Claude Code ignores the `model` field in subagent definitions, and Claude can't pass a model when it starts a subagent. Two kinds of subagent are exempt from the forced model and still run on their parent conversation's model: a fork, and a skill that runs in a subagent with `model: inherit`.